# Comparing three Claude Code mods: blast-radius, replay-theater and token-weather

In the `anthropics/claude-code-playground` repository on GitHub, a mod is a plugin with a hooks module that can alter Claude Code's behavior and render its own UI, for instance a pane with buttons or a line above the prompt. The three mods in the repository put those abilities to different uses.

| | `blast-radius` | `replay-theater` | `token-weather` |
| --- | --- | --- | --- |
| Subject | Risky shell commands | File edits that Claude made in the last turn | The context window |
| What it does | Holds the command and shows what it would change | Lets the user step through the edits | Draws a live forecast |
| What the user sees | Proceed and Cancel buttons | One diff at a time | A forecast above the prompt |

**Looking ahead at a command.** `blast-radius` holds a dangerous shell command and displays the changes that the command would make. Its examples of risky commands are `rm -rf`, `git reset --hard`, a force push and a migration. The user then picks between a Proceed button and a Cancel button.

**Looking back at edits.** `replay-theater` deals with work that is already done. It takes the file edits from Claude's most recent turn and lets the user move through them diff by diff.

**Watching the context window.** `token-weather` concerns neither commands nor files. It draws a forecast of the context window above the prompt, and the forecast is live.